An engineer is writing a thin HTTP client for a warehouse scheduling tool that will use Claude Managed Agents, the beta feature that runs agents with a container per session. His design doc has a table with one blank row per resource, because he assumes each part of the API has its own opt-in flag.

Most of those rows share one value. The beta header `managed-agents-2026-04-01` enables Agents, Environments, Sessions, Events, Session Resources, Session Threads, Outcomes, Multiagent, Vaults, Credentials and Deployments. On raw HTTP he sends it like this:

```
anthropic-beta: managed-agents-2026-04-01
```

His client can therefore use this value when it creates an agent, starts a session or streams events. Memory Stores is not on the list, because memory store endpoints use `agent-memory-2026-07-22` in its place. The Anthropic SDKs would set these headers automatically.